Dense legal language and technical jargon can slow a professional's understanding of a document. A fixed layout helps: Claude can write each summary to a format chosen in advance, so key points are quicker to grasp and different documents are simpler to set side by side. Wanting that outcome is a key indicator for using Claude in legal work, and the output is described as clear, concise, and standardized summaries.